**How do I get data from our other tools into an artifact?**

*I thought Claude Code could only build these pages from files in my repo. The numbers I want on a dashboard live in another system.*

The repository isn't the limit. An artifact is an interactive page that Claude Code publishes to claude.ai, and Claude builds it from anything your session can reach, including your codebase and data from connected tools. Connect MCP servers to Claude Code, and Claude can pull data into the artifact while it builds the page. Then ask for what you want:

```text
Build a dashboard artifact of last week's deploy failures by service and keep it updated as you investigate.
```

Artifacts require a Pro, Max, Ultra, Team, or Enterprise plan.